**The trailing `assistant` entry in `messages`**

The last entry in `messages` on a resuming request is a single `assistant` message holding the paused turn's complete blocks. Resumable Messages (Claude API, beta) uses that same message for every response of the turn, so the blocks from a second or third pause are added to it rather than placed in new entries. There is one exception: while the paused turn has no complete block at all, `messages` is sent unchanged, without an `assistant` message for that turn.